**Our issue-triage bot ends with a label and a sentence or two of summary. That's already short, so surely the output format has no savings left?**

Anthropic found some. In August 2026 it ran a 20-issue triage job on Claude Sonnet 5 with prompt caching on and thinking at the model's default, three runs per format. The original instruction asked for two lines, LABEL and SUMMARY. The shorter one began:

```
4. Finish with exactly one line in this form: DECISION | LABEL | REASON
```

It went on to list the allowed DECISION and LABEL values, limit REASON to one clause under 15 words, and forbid output after that line. The one-line answer used 39% fewer output tokens than the two-line answer and cost 13% less per run.